**Q: Where do I find Anthropic's buying agent, and what happens when I use it?**

As Anthropic sales development leader Carl Johnson described it on September 30, 2026, the buying agent is a simple chat experience that helps customers understand which Claude plan is best for them. Anthropic deployed it where customers were already asking questions: on the Contact Sales and Pricing pages, inside the Claude.ai product, and in Anthropic's emails. You begin by describing what your team needs. The agent asks a few follow-up questions, answers your questions about pricing, security and data, and then recommends a plan and a seat count.